**Pulling brand information from a URL with QuickDesign**

Getting a site's colors, fonts, logo and description back in one synchronous call is the job of `brand scrape <url>` in the QuickDesign CLI. A deeper profile, which QuickDesign calls Brand DNA and which covers voice, audience and offer, comes from `brand dna <url>`, a Claude-run extraction delivered over server-sent events (SSE). An agent that wants each streamed frame as newline-delimited JSON adds `--output events`; without it, only the final JSON is printed. These are the only two `brand` commands in `@quickdesign/cli`, documented in the quickdesign folder of anthropics/claude-plugins-community.

```
quickdesign brand dna <url> --output events
```